**Claude in Chrome runs in the browser on someone's laptop, so all of those conversations should be in the Compliance API's local session list. Correct?**

Querying only the local list can miss some. A Claude in Chrome conversation can show up in the Compliance API in one of three forms: a local session, a remote session, or a chat.

The classic side panel and scheduled shortcuts, running on the user's machine, are returned by the local session endpoints (`/v1/compliance/apps/sessions/local`) with `product_surface` set to `claude_in_chrome`. For full coverage, also account for the remote session endpoints (`/v1/compliance/apps/sessions/remote`) and the chat endpoints, which use the same Compliance Access Key and `read:compliance_user_data` scope. The session endpoints are Claude Enterprise only, and Claude in Chrome coverage is in beta.